**Can I talk to Claude on my phone instead of typing?**

*I just installed Claude on my phone, and thumbing out long prompts on a small keyboard is slow. Is there a way to say my question out loud?*

Yes. The Claude mobile apps have a feature called dictation, which lets you speak your prompt to Claude instead of typing it. A prompt is simply the message or question that you send to Claude. When you dictate, your spoken words are converted to text, and that text goes to Claude as though you had typed it yourself. Look for the term "dictation" when you want to enter a prompt by voice in the Claude mobile apps.